A build engineer dreads a difficult configuration change to his team's project and doubts that an AI model could help with anything that involved. Anthropic's customer case study on JetBrains mentions a task of this kind. It said Claude excelled in complex scenarios such as applying GraalVM to a Gradle project, which it called a notoriously complex task. The example came under agentic workflows, one of three areas in which JetBrains integrated Claude, through Amazon Bedrock, into its suite of development tools. The other two were documentation generation, where Claude writes documentation for code, and user-driven refactoring, where Claude handles improvements that a developer requests. JetBrains' internal benchmarks put the gains in those two areas at 19% and 59% over a popular frontier LLM.